**`body` replaces everything**

`body`, passed as a request option in the last argument of an Anthropic TypeScript SDK method, becomes the entire request body. It isn't added to what the method would have sent. The consequence is clearest on `client.messages.create()`, where using the option drops `model` and `messages`. Its intended use is getting extra parameters onto calls that would otherwise silently drop them, namely `DELETE` requests and methods with no query or body parameters of their own.